**Clone and fetch timeout**

The clone and fetch timeout on a Claude Code self-hosted runner is 30 minutes. A runner is the process you deploy inside your network to run cloud sessions, and it clones or fetches the repository as part of starting each one. If either operation takes over 30 minutes, the session fails to start. Self-hosted environments are in public beta on Team and Enterprise plans.